**`package.json` edits for the `weather-server-typescript` sample**

The `package.json` of `weather-server-typescript`, a sample TypeScript Model Context Protocol (MCP) server, is edited to reflect the publisher's own information before the server is published to the MCP Registry (currently in preview). The `name`, `version` and `description` values change, and a `repository` object is added:

```diff
 {
-  "name": "mcp-quickstart-ts",
-  "version": "1.0.0",
+  "name": "@my-username/mcp-weather-server",
+  "version": "1.0.1",
   "main": "index.js",
```

```diff
   "license": "ISC",
-  "description": "",
+  "repository": {
+    "type": "git",
+    "url": "https://github.com/my-username/mcp-weather-server.git"
+  },
+  "description": "An MCP server for weather information.",
   "devDependencies": {
```